A developer running a meal-planning app is sketching a nightly job to purge old safety data from the Google Cloud Storage bucket that her Claude workspace uses. She wants to know whether those objects pile up forever.

They don't. The bucket is customer-owned storage for Enterprise Frontier Safeguards (EFS, in beta), which keeps a workspace's Sealed Safety Data in the customer's own cloud account. A bucket created by the setup file `customer-bucket-setup-gcs.tf` has its own lifecycle rules, and these work in two stages. Each object of Sealed Safety Data is deleted after it is 28 days old. It is then permanently removed at least a day later.

The age counts per object, and the bucket's rules do the deleting, so her job would duplicate them for Sealed Safety Data. The setup also needs `constraints/storage.softDeletePolicySeconds` to allow 0, and `constraints/storage.retentionPolicySeconds` must not apply to the project.